Nadia develops a host application for field biologists whose MCP server links to sensor exports. Some exports are tiny and some are huge, and she wants to show people how big each one is and judge whether it would crowd the model's context window.

In the Model Context Protocol (MCP) schema, version 2026-07-28, a `ResourceLink` (a pointer to a resource that the server can read) may include `size`. The number is the size of the raw resource content in bytes, measured before base64 encoding or any tokenization. Hosts can use it to display file sizes and to estimate context window usage.

```json
{
  "type": "resource_link",
  "uri": "file:///exports/pond.csv",
  "name": "pond.csv",
  "size": 48213
}
```

The value is neither a token count nor an encoded length. It is optional and given only if known, so Nadia's code must cope with links that omit it.